Managing the participants in a referral or affiliate program through Claude can mean adding one (`growsurf_add_participant`), emailing one (`growsurf_email_participant`), deleting several in bulk (`growsurf_bulk_delete_participants`) or creating a mobile participant token (`growsurf_create_mobile_participant_token`). A delayed referral has its own cancellation tool, `growsurf_cancel_delayed_referral`. The Claude marketplace plugin that supplies these five tools is GrowSurf.